**Raising effort on a task that shouldn't need it**

Turning up effort for work that ought to be manageable often points to a problem earlier in the chain. The cause may lie in the context supplied, in CLAUDE.md, or in the way the task was scoped. A vague prompt, missing tool connections or missing skills are the things to rule out before touching any setting. This order of troubleshooting for Claude Code comes from Lydia Hallie's article "Choosing a Claude model and effort level in Claude Code" (July 7, 2026), where effort means how much work Claude does on a request.